**None of the library plugins cover my workflow. Is there help for making my own Claude plugin, or do I start from an empty folder?**

Anthropic provides a plugin for exactly this job, called Plugin Create. It walks you through the process of building a custom Claude plugin from scratch, meaning your own package of skills, connectors, and sub-agents. If a blank start isn't appealing, you can take any Anthropic-built template and modify it to suit your workflow. For details on plugin structure and formatting, see the Plugins reference in the Claude Code docs. A custom plugin file that you built yourself can then be uploaded to Claude.